"I signed in through the browser this morning, so why is it still on the old key?" The question comes from a developer of a crossword-clue checker who ran `ant auth login`, picked a workspace, and saw no change.

The cause is an `ANTHROPIC_API_KEY` line added to his shell profile months ago. As long as that variable is set, the Claude SDK and the `ant` CLI use it and never look for a CLI sign-in. The same thing happens to a server or CI job that has been set up for Workload Identity Federation.

The fix has two steps. First, unset the variable everywhere the code runs, which for him includes removing the profile line. Then check which credential the CLI has switched to:

```bash
unset ANTHROPIC_API_KEY
ant auth status
```

His SDK client, created with no arguments (in Java, with `fromEnv()`), then finds the stored sign-in token itself.